**Q: Weird one. I passed some fields as flags and piped the rest from a script into `ant beta:agents create`. The agent was created with no errors, yet the piped settings aren't on it. Wouldn't `ant` have complained?**

Only if a required field had been missing. Anthropic's `ant` CLI checks stdin once, for up to 10 ms, and ignores it when a running command hasn't delivered anything in time. If the flags already cover every required field, `ant` sends the request without the body and gives no warning. Success therefore tells you nothing about whether the body was read.

For this Managed Agents (beta) call, capture the script's output before `ant` runs, then pass it as a here-string in bash or zsh:

```sh
body=$(python3 gen.py) && ant beta:agents create --name "Research Agent" <<<"$body"
```